# Helm and Docker Compose Side by Side: MCP Tunnel Security Tasks

A tunnel stack for MCP tunnels on Claude Platform (research preview) can be deployed with Helm on Kubernetes or with Docker Compose. The security goals match, but the mechanisms differ.

| Task | Helm | Docker Compose |
|---|---|---|
| Limit network reach | NetworkPolicy | Host firewall rules |
| Stop for teardown | `helm uninstall mcp-tunnel -n mcp-tunnel` | `docker compose down` |
| Stop for a suspected breach | Same command as teardown | `docker compose down --timeout 0` |
| Credential storage | Kubernetes Secrets | `data/`, plus the shell environment for a manual-flow token |

**Network reach.** In either deployment, the proxy and cloudflared should be able to contact only the destinations listed in the MCP tunnel network requirements. A companion rule also holds for both: an MCP server should offer just the tools and data its purpose calls for.

**Helm credentials.** With programmatic access, the setup component creates one Secret that carries the release's name. Without programmatic access, the operator creates `mcp-tunnel-token` and `mcp-tunnel-cert` by hand. One command deletes whichever apply:

```bash
kubectl -n mcp-tunnel delete secret \
  mcp-tunnel mcp-tunnel-token mcp-tunnel-cert \
  --ignore-not-found
```

**Compose credentials.** Certificates and private keys are files in `data/`. The tunnel token is at `data/tunnel-token` in the programmatic flow and in the shell environment in the manual flow. Teardown removes the files this way:

```bash
sudo rm -rf data
```

Neither `config/` nor `docker-compose.yaml` contains secrets, so both may stay for re-provisioning or be deleted as well.